# Glossary: the events in a raw Claude Messages API stream

Setting `"stream": true` on a Messages API request makes the response arrive as server-sent events (SSE). Each event has a name and a JSON payload whose `type` matches that name.

**`message_start`.** The single opening event. Its `message` has an `id`, `"role": "assistant"`, the `model` and `"content": []`. Both `stop_reason` and `stop_sequence` are null at this point.

**`content_block_start`, `content_block_delta`, `content_block_stop`.** The frame around one content block. A response can hold several blocks, and a block can receive several deltas between its start and its stop.

**`message_delta`.** One or more of these follow the content blocks and report top-level changes to the message. The stop reason appears here, and the token counts in `usage` are cumulative:

```sse
event: message_delta
data: {"type": "message_delta", "delta": {"stop_reason": "end_turn", "stop_sequence":null}, "usage": {"output_tokens": 15}}
```

**`message_stop`.** The single closing event.

**`ping`.** An event whose payload is `{"type": "ping"}`. A stream can contain any number of them, dispersed among the other events.

**`error`.** An occasional event that reports a failure inside the stream. During high usage it can be an `overloaded_error`, the condition that would normally be an HTTP 529 without streaming:

```sse
event: error
data: {"type": "error", "error": {"type": "overloaded_error", "message": "Overloaded"}}
```

Applications built on an Anthropic SDK don't receive this event. The SDK ends the stream, and the code reading it gets an error instead.

**Unknown event.** Any type that the reading code doesn't recognize. Anthropic's versioning policy allows new event types to be added, so a reader should handle them gracefully.